Tamper evidence is the property that the Access Transparency transparency log (beta, Anthropic's Compliance API) delivers: what Anthropic committed to the log has not changed since. Completeness and accuracy are outside its guarantee. The log does not prove that every access was recorded, nor that a recorded event describes its access correctly. Having the log also makes no difference to what Access Transparency covers or to the time at which events arrive.